A developer adding semantic search to a retrieval-augmented generation (RAG) application has to turn text chunks into embeddings, the numerical representations of meaning used to find content related to a question. That job goes to a specialized embedding model that is separate from the model receiving the final prompt. The reason for the second model is that generating embeddings directly is something Claude can't do.